The coding agent pattern on Claude Platform pairs the text editor tool with the bash tool. The text editor reads and modifies files, and bash runs tests and build commands. Together they support the canonical software-development loop, in which Claude inspects the code, makes an edit, runs the tests and repeats. The `tools` array for a Claude API request looks like this:

```json
{
  "tools": [
    { "type": "text_editor_20250728", "name": "str_replace_based_edit_tool" },
    { "type": "bash_20250124", "name": "bash" }
  ]
}
```